The Enterprise Frontier Safeguards (EFS, in beta) application leaves out promptable offerings, which are products where people outside the company prompt the model and get open-ended responses. Each customer of such a product has to apply for EFS or for Legacy zero data retention (Legacy ZDR). The exception is when Anthropic lets the company check eligibility itself.